**I've heard it's better to replace a suspect server than to clean it. Does Anthropic's security guidance agree?**

It presents replacement as an option under certain conditions. In "Seven security projects for defenders to start now" (December 2026), Michael Moore argues that flexibility matters as much as hardening. If infrastructure is defined in code and built from known-good images, you can replace a suspect host instead of cleaning it, once you've captured the evidence needed to investigate. Likewise, short-lived credentials with automated rotation can be rotated quickly, though signing keys, CA roots, and secrets held by third parties need separate plans. Moore also advises building and testing emergency switches, such as cutting off a vendor's access, disabling a feature, or running a service in a degraded mode.